**`claude plugin validate` and the marketplace `name` field**

`claude plugin validate <path>` is the Claude Code command that checks a plugin marketplace. It accepts either the marketplace root directory or the `marketplace.json` file. Each marketplace-level problem is reported at one of two levels, Error or Warning. The top-level `name` produces an Error in these cases:

- It is empty: `Marketplace must have a name`.
- It contains spaces. The message recommends kebab-case, such as "my-marketplace".
- It contains `/`, `\` or a `..` sequence.
- It is exactly `.`.

```bash
claude plugin validate .claude-plugin/marketplace.json
```